Sending `output-300k-2026-03-24` as a beta header on a Message Batches API request enables extended output, which moves the `max_tokens` cap (the most tokens Claude may generate for one request) from 128,000 up to 300,000. The higher cap applies to models that list a batches ceiling in the output limits table. Claude Opus 5.6 and Claude Sonnet 5.6 are excluded in practice: asking either for more than 128,000 output tokens fails despite the header, and that failure might stay hidden until the batch ends.